**I've only ever thought of prompt caching as a billing trick. For Claude batches, does it do anything for speed?**

Potentially, yes. In Claude's Message Batches API, prompt caching can reduce processing time for batch requests in addition to reducing their cost. You enable it by marking shared content, such as a long document in the system prompt, with `"cache_control": {"type": "ephemeral"}`.

Treat the time benefit as possible rather than promised. Both the speed gain and the savings are subject to cache hits, and in batches those come on a best-effort basis, since the requests are processed asynchronously and concurrently. Typical hit rates fall between 30 percent and 98 percent depending on traffic patterns.